`contextlib.suppress(asyncio.CancelledError)` wraps the final `await task` when you run a Python `EnvironmentWorker`, the self-hosted worker for Claude Managed Agents (beta). The task holds `worker.run()`, and the signal handlers cancel it on SIGINT or SIGTERM:

```python
task = asyncio.create_task(worker.run())
loop = asyncio.get_running_loop()
for signum in (signal.SIGINT, signal.SIGTERM):
    loop.add_signal_handler(signum, task.cancel)
with contextlib.suppress(asyncio.CancelledError):
    await task
```

Canceling the task, as opposed to killing the process, lets the worker stop its in-flight work item and upload changed memory files before it exits.